**Troubleshooting: List Federation Rule Workspaces (Claude API)**

This entry covers the beta organization endpoint `GET /v1/organizations/federation_rules/{federation_rule_id}/workspaces`, which reports where a federation rule is enabled.

*The call does not work with my Admin API key.*
Admin API keys are not a valid credential here. The endpoint requires an OAuth access token whose scope is `org:admin`. Run `ant auth login --scope org:admin` to get one, or obtain it through a workload identity federation rule, and send it as the bearer token in the `Authorization` header.

*A workspace I expected is missing from `data`.*
Check how the rule was attached to workspaces. The endpoint returns only enablements made explicitly for individual workspaces. When a rule uses `applies_to_all_workspaces`, or has a legacy single `workspace_id`, that information lives on the rule. Inspect those two fields on the federation rule before concluding that it does not cover the workspace.

*I sent `limit=5` and received more than five results.*
This is the expected behavior. Every workspace enablement for the rule arrives in one response. The server accepts `limit` without complaint, but the value changes nothing.

*I cannot fetch a second page.*
There is none to fetch. `next_page` comes back as `null` on every call to this endpoint, so no cursor is ever issued, and the `page` parameter is accepted with no effect. A missing workspace is therefore never waiting on a later page.